**Making company laptops use only the company sign-in**

An administrator has rolled out a self-hosted Claude apps gateway, where developers sign in with corporate SSO. Old personal keys linger on some laptops, and she wants sessions to rely on the gateway sign-in alone.

Claude Code does that when all three conditions are true:

* The session starts from a terminal or IDE.
* The machine's managed settings set `forceLoginMethod` to `"gateway"` or set `forceLoginGatewayUrl`.
* No cloud provider is selected through a variable such as `CLAUDE_CODE_USE_BEDROCK` or `CLAUDE_CODE_USE_VERTEX`.

She deploys this in `managed-settings.json`:

```json
{
  "forceLoginMethod": "gateway"
}
```

The behavior requires Claude Code v2.1.261 or later. A machine that sets only `forceLoginGatewayUrl` needs v2.1.265 or later. She checks versions across the fleet, and she looks for developers who still select a cloud provider through a variable, since their sessions don't meet the third condition.